**Do I have to build the request body by hand so that Amazon Bedrock sees my user profile ID, or will the Python SDK do it?**

The SDK does it, provided you use the latest client for `bedrock-mantle` (Claude in Amazon Bedrock). Bedrock looks for the ID, which attributes the request to an end customer, in a top-level `user_profile_id` body field. Pass it as an argument and `AnthropicBedrockMantle` places it there:

```python
from anthropic import AnthropicBedrockMantle

client = AnthropicBedrockMantle(aws_region="us-east-1")

message = client.messages.create(
    model="anthropic.claude-opus-5-5",
    max_tokens=1024,
    messages=[{"role": "user", "content": "Hello, Claude"}],
    user_profile_id="uprof_011CZkZCu8hGbp5mYRQgUmz9",
)

print(message)
```

Link the AWS account to the organization that creates your user profiles first. Avoid the SDK client for the Claude API here, because it uses the `anthropic-user-profile-id` header, which Amazon Bedrock doesn't read.